**Hearing about relevant posts in channels you don't read**

If news about your subject is scattered across several Slack channels, Claude can bring the matching items to your own channel. List the channels and state the topic, since having both is what makes the results worthwhile:

```text
@Claude watch #eng-announce and #design-announce. Once a day, post here if anything is relevant to user education. Skip days with nothing.
```

Your own channel can be included as well, for example to get a morning summary of it. In Claude Tag this standing job is a watch, one type of routine.